**Third-party resources blocked on a cross-origin isolated Zoom page**

External content can stop loading once a Zoom Meeting SDK Web page is set up for SharedArrayBuffer. A developer can mark external resources such as images with `crossorigin="anonymous"`:

```html
<img src="https://example.com/image.jpg" crossorigin="anonymous">
```

Alternatively, the embedder policy header can be switched to `credentialless`. Both remedies come from the Zoom plugin's SharedArrayBuffer guide, which traces the blocking of resources without CORS headers to `Cross-Origin-Embedder-Policy: require-corp`.